**Is the goal with AI agents basically to build the most advanced architecture my team can pull off? I assumed more sophistication means better results.**

No. Anthropic argues against that in its guide "Building effective AI agents". The closing chapter, Chapter 04, "Looking forward: the future of building AI agents", says that successful implementation requires "aligning technical complexity with business value rather than chasing the most sophisticated architecture you can build." By that advice, the test for an agent design is whether its complexity matches the business value it delivers. The fact that your team is able to build a more elaborate system is not, on its own, a reason to build it.